**Architecture decision record: geography for a build-triage agent on Claude Managed Agents**

*Context.* We are launching an agent that reads failing builds and runs diagnostic tools. It runs on Claude Managed Agents through Claude Platform on AWS, uses claude-sonnet-5-6, and has one memory store attached. Three location choices came up.

*Decision 1: pin the inference geo.* Inference geo is where model inference runs. We set `inference_geo` to `"us"` in the agent's model configuration, which fixes the geography serving model requests for sessions of this agent. Leaving it unpinned was the alternative, in which case each request follows the workspace's default inference geo. The pin is not absolute, because a session can override it at creation.

*Decision 2: accept the workspace geo.* Workspace geo governs storage at rest and the location of endpoint processing, such as code execution and image transcoding. It is a workspace-level setting configured in the Claude Console, and Managed Agents respects it. On Claude Platform on AWS it is not configurable: Managed Agents sessions there run with workspace geo `"us"`. We have nothing to set.

*Decision 3: self-host the sandbox.* With a self-hosted sandbox, tool execution and the sandbox filesystem stay on infrastructure that we control.

*Consequences.* The self-hosted sandbox does not bring all session data onto our machines. The memory store's contents remain stored by Anthropic, and they are copied into our sandbox for the session. Code that creates sessions needs review whenever it overrides the agent's `inference_geo`. If someone removes the pin, a later change to the workspace's default inference geo would apply to this agent's requests.